`client.messages()` is the non-beta request path in the Claude API Java SDK, and its types live in `com.anthropic.models.messages`. The non-beta features include user profiles, Agent Skills, cache diagnostics, generated files, the memory tool, programmatic tool calling, strict tool use, tool search and web search. Context editing, the MCP connector and task budgets are the exceptions, because they go through `client.beta().messages()`. Both packages define a class called `MessageCreateParams`, so the import has to match the path that is being called.